`idp_connection_id` on the `sso_login_failed` activity in the Claude Compliance API feed (`GET /v1/compliance/activities`) identifies the identity provider connection that a failed SSO (single sign-on) sign-in came through. The value is `null` or absent when the sign-in was not matched to one of the parent organization's identity provider connections. Activities recorded before the field was introduced do not include it.